**Let the server pause before the client hangs up**

Two clocks can run on a long Claude API call: the server's and, if you configured one, your HTTP client's cap on total duration. The client's clock should never expire first, or it stops waiting before the response arrives. Match the cap to the server timeout of Resumable Messages (beta), or go higher. If your requests can't run for 60 minutes, shorten the server timeout so the turn pauses sooner, and keep the client cap at or above the new value.